Sofia, a solutions architect at a manufacturer, sketched a plan with a separate policy checker for each way her colleagues use Claude: one for chat, one for Claude Code, one for Cowork, and more for the plugins and connected tools that teams keep adding. The maintenance estimate looked grim.

A single configuration of inference hooks replaces that sketch. The feature, generally available on Claude Enterprise plans, has Claude send prompts to an organization-hosted server that answers allow or deny. One setup covers the whole organization: Claude, Claude Code, Cowork, and more, including tool calls made through skills, plugins, and connected tools. For the server to receive tool calls before they run, the "Validate tool calls" setting must be on. Owners and Primary Owners turn on and manage the feature.